When a developer calls a Claude model through Microsoft Foundry, the payment channel for that usage is the Azure Marketplace, and the place to manage the resulting costs is the Azure subscription. The usage is billed in a unit named Claude Consumption Units. This arrangement covers Claude in Foundry resources under the Global Standard and US Data Zone Standard deployment types.